**`deployment-mode.txt`**

`deployment-mode.txt` shows whether Claude Desktop on a given device is in third-party mode, meaning it is running as Claude Desktop on 3P with inference routed through a third-party provider. The file is part of the diagnostic report. To get it, choose Help > Troubleshooting > Generate Diagnostic Report in the app and look inside the exported file. Admins use this check on devices when piloting a move from Claude Enterprise.